**`CLAUDE.md` and auto memory are not a substitute for `autoMode.allow`**

A project's `CLAUDE.md` file and Claude Code's auto memory can both state that an action is fine, but the auto mode classifier, which screens tool calls in place of routine prompts, might not count those files as your approval. When a policy denial blocks a routine action you want allowed, add an `autoMode.allow` entry for it anyway, in settings the classifier reads, usually `~/.claude/settings.json`.